The load step of a self-hosted Claude Managed Agents restore targets a separate database, `<database>_restored`, and leaves the current one unharmed if the load fails. Before loading, stop the clients along with any workers that you started yourself. A new PostgreSQL database is open to connections from any role, which could then read its live session text. Where the current database restricts `CONNECT` or has default privileges, apply the same settings immediately after creating `<database>_restored`.